Read access through the Zoom Whiteboard MCP (Model Context Protocol) server involves two OAuth scopes, and the gateway advertises one more that is write-capable. The Zoom plugin in anthropics/knowledge-work-plugins records all three in its `zoom-mcp/whiteboard` skill. For write-capable Whiteboard metadata, the gateway advertises `whiteboard:write:whiteboard`. For reading, the scopes are named `whiteboard:read:list_whiteboards` and `whiteboard:read:whiteboard`.